**When a per-person report stops short**

Lena's nightly export of Claude artifact counts always arrived in one response. After she broke it out per employee, many colleagues were missing from the file.

Her request to the Claude API's Get Artifact Activity endpoint, `GET /v1/organizations/analytics/artifacts`, now paginates. Without grouping, the endpoint returns the whole artifact-type cube (counts per artifact type and shared status) in full, and `next_page` is always null. Only queries with `group_by[]` are split into pages. To continue, Lena takes the opaque cursor in the response's `next_page` field, passes it unchanged as the `page` parameter, and repeats until `next_page` is null. The `page` parameter is valid only with `group_by[]`, so her ungrouped export should never send it.

```bash
curl -G https://api.anthropic.com/v1/organizations/analytics/artifacts \
    -H 'anthropic-version: 2026-10-21' \
    -H "Authorization: Bearer $ANTHROPIC_API_KEY" \
    -d 'date=2026-09-01' \
    -d 'group_by[]=user_id' \
    --data-urlencode "page=$NEXT_PAGE"
```